An investor relations manager's starting list mixes independent startups, a division of a larger group, and a name that the database does not recognize. She needs to know what happens to each. The funding-digest skill in the S&P Global plugin checks all such seed companies first:

```
get_info_from_identifiers(identifiers=[all_seeds_for_this_sector])
```

It then sorts the results into two buckets. Companies that resolve with `status` "Operating" proceed to competitor expansion, the step that adds similar companies to the list. Unresolved names and subsidiaries are retried with an alias or legal name from the seeds file, `references/sector-seeds.md`. Subsidiaries are noted for context but excluded from funding queries, since the skill says they return zero funding rounds and their capital events are tracked at the parent level.